**Reviewing a pull request that deletes `max_tokens` tuning because "the task budget covers it now." Approve?**

Push back, since the two limits do different jobs on the Claude API even though both count tokens. They differ first in scope: `max_tokens` applies to one response, and a task budget is one allowance running across every request in the loop. They also differ in force. `max_tokens` is a stop: the API enforces it and Claude can't see it. A task budget is a signal: Claude sees it counting down and can pace its work, but nothing enforces it. The budget therefore can't serve as the hard ceiling on a response. Keep `max_tokens` as a backstop set above what healthy responses need, and treat the budget as pacing.